**If we move our self-hosted Claude Managed Agents server from a gateway to the Claude API, will `system.message` events start working for the model that came out after our server release?**

Switching providers won't turn them on. For a model newer than the server's release, `system.message` events are off by default under every `inference.provider` value: `anthropic`, `bedrock`, `vertex`, `foundry` and `gateway`. The default holds even when the server finds the model by itself in the Claude API's model list.

Before you enable the events, review `system_message_supported`, a setting of model entries. If you add a model entry along the way, also set its `effort_default`, or the model can inherit an earlier model's default effort level. Restart your servers after you change a setting.